**First-day questions about Claude Managed Agents in Go**

*What do I install?* Managed Agents support ships inside the regular Anthropic Go SDK, so one command covers it:

```bash
go get github.com/anthropics/anthropic-sdk-go/v2
```

The main import path is `github.com/anthropics/anthropic-sdk-go/v2`, and its package name in code is `anthropic`. Client options, such as the one that sets an API key, come from a second import, `github.com/anthropics/anthropic-sdk-go/v2/option`. The Managed Agents calls sit under the client's `Beta` namespace.

*Where does the client find my credentials?* If you call the constructor with no arguments, it looks at your environment. It can use `ANTHROPIC_API_KEY`, or `ANTHROPIC_AUTH_TOKEN`, or a profile saved by `ant auth login` from the Anthropic CLI. For work on your own machine, this is the form to prefer, and it keeps keys out of the source code.

```go
client := anthropic.NewClient()
```

*Can I hand the client a key directly?* Yes, through `option.WithAPIKey`. Reserve this for situations in which one specific key must be injected. It is not the everyday pattern.

```go
client := anthropic.NewClient(
    option.WithAPIKey("your-api-key"),
)
```

*My client works. Can I open a session now?* Only once an agent exists. A session is a run of an agent, and it must point at an agent that has already been created. In Go code, `client.Beta.Agents.New()` therefore comes first and `client.Beta.Sessions.New()` comes after it, using the ID that the first call returned.